`notifications/tasks/created`, the message announcing that a task exists, is never sent by a receiver that does not support tasks, per the Model Context Protocol (MCP) proposal SEP-1686 (created 2025-10-20). Such a receiver ignores the task metadata in incoming requests. The missing notification allows the requestor, the party that sent the request, to fall back to waiting for the response to its original request. SEP-1686 preserves the design of the experimental tasks feature in the `2025-11-25` specification and is not revised for changes made after finalization.